**Code review: account linking in a Sign in with Claude callback (Python)**

This pull request handles the last step of Sign in with Claude (beta), where the back end finds or creates an account from a validated ID token. `claims` holds the token's claims, and `db` is the team's own data layer.

```python
def link_account(claims, db):
    email = claims["email"].lower().split("+")[0]
    return db.upsert_by_email(email, sub=claims["sub"])
```

**Comment 1: the upsert.** Remove it. Accounts must not be upserted on the email address. For a `sub` (the user identifier for this app) that you haven't seen, query by the `email` claim without regard to case, then compare each candidate in application code. The database might return an address that isn't really the same, and this function would then put the user inside another person's account.

**Comment 2: `.lower()`.** A built-in case function might change letters outside A to Z. Lowercase only that range, and do it to both the stored address and the claim.

**Comment 3: `.split("+")`.** The full addresses have to be identical, so nothing after a `+` may be dropped, and dots may not be stripped either. When the two differ, don't touch that account.

**Comment 4: the suggested library option.** Turning on an authentication library's link-by-email feature is acceptable only if it follows every account-linking rule of this step.

**Comment 5: the settings page.** This function is also called when an already logged-in user adds Claude as a login method. That case needs its own protected path. After its form and session checks pass, it does no email lookup, saves `sub` on the logged-in account, and shows an error if a different account already holds that `sub`. After either outcome, it deletes the stored account ID, `state`, `nonce`, and code verifier to prevent reuse.